**Restricting a deploy command to dev, staging or prod**

A Claude Code plugin command that should deploy only to `dev`, `staging` or `prod` can test its first argument, `$1`, with an anchored `grep` pattern that falls back to printing `INVALID`:

```markdown
!`echo "$1" | grep -E "^(dev|staging|prod)$" || echo "INVALID"`
```

The prompt follows with a block of the form `$IF($1 in [dev, staging, prod], ..., ERROR: ...)`. Its first branch deploys, and its error branch reads `ERROR: Invalid environment '$1'. Must be one of: dev, staging, prod`. The plugin-dev plugin's command-development reference, in anthropics/claude-plugins-official, gives this as its Input Validation example.